A developer at a meal-planning startup has moved her app to a current Claude model and is rewriting the system prompt to bring the bill down. She scores each rewrite on her eval, a fixed set of test cases that measures quality. The first two rewrites cut cost noticeably, and she has blocked out two more weeks for further edits.

That schedule overestimates what is left. In an eval-driven cost-reduction search for a Claude-powered app, where the goal is lower cost at equal or better quality, the wins from prompt editing come in rounds 1-2. A round is one pass of editing the prompt and measuring the result, and later rounds are unlikely to add savings. She should put her strongest edits into the first two rounds, such as removing instructions that trigger redundant actions like "verify twice". The pattern comes from benchmark evals, so she confirms it on her own eval.